# Annotated listing: an on-call assistant gains a log search tool

An on-call assistant built on the Claude Messages API starts with one tool. After the first user turn, the application learns that a log backend is available. This Python SDK request gives `claude-opus-5-6` a new tool without modifying `tools`.

```python
client = anthropic.Anthropic()

response = client.beta.messages.create(
    model="claude-opus-5-6",
    max_tokens=1024,
    betas=["inline-tools-2026-09-15"],  # (1)
    tools=[{  # (2)
        "name": "get_alert",
        "description": "Fetch an alert by ID.",
        "input_schema": {"type": "object",
                         "properties": {"id": {"type": "string"}},
                         "required": ["id"]},
    }],
    messages=[
        {"role": "user", "content": "Find timeout errors in the checkout logs."},
        {"role": "system", "content": [{  # (3)
            "type": "tool_addition",
            "tool": {"type": "tool_definition", "definition": {
                "name": "search_logs",
                "description": "Search application logs for a phrase.",
                "input_schema": {"type": "object",
                                 "properties": {"phrase": {"type": "string"}},
                                 "required": ["phrase"]},
            }},
        }]},
    ],
)

for block in response.content:
    if block.type == "tool_use":  # (4)
        print(block.name, block.input)
```

1. The feature is in beta. This one header enables defining tools by value and also adding or removing them by reference, so `mid-conversation-tool-changes-2026-07-01` can be left out. It is accepted on the Claude API, Claude Platform on AWS, Claude Models on Google Cloud (Anthropic managed) and Microsoft Foundry.
2. `get_alert` has no `defer_loading: true`, which makes it non-deferred. With one such tool present, the start of the rendered prompt stays the same when `search_logs` arrives. A tool search tool would meet the same requirement.
3. The appended system message carries the complete definition of `search_logs`. Since `tools` and the earlier messages are sent unchanged, the prompt cache still hits and only this message is processed as new input.
4. From the system message onward, `claude-opus-5-6` can call `search_logs` just as it calls a tool declared in `tools`. The call is an ordinary `tool_use` block, so the existing loop over `response.content` handles it.